Some documents at a fund carry a particular label, and a desktop support lead wants one analyst blocked from using the Claude for Office add-in on them. A deny statement in `access_policies` does this. That key is an array of allow/deny statements returned per user by the bootstrap endpoint, the HTTPS handler the company hosts for the add-in. The claude-for-msft-365-install plugin's bootstrap command gives this example:

```json
"access_policies": [
  { "effect": "deny", "action": "addin.access",
    "resource": { "type": "open_file",
      "identifiers": [{ "type": "mip_label_guid", "equals": "<guid>" }] } }
]
```

The `effect` is `deny`, the `action` is `addin.access`, and the resource is an `open_file` matched by its MIP label GUID. `<guid>` is a placeholder for the real label GUID. Since this array replaces the manifest's array for the analyst, any org-wide statements belong in it as well.